Polywhaler's Bitcoin price forecast is an hourly forecast that Claude can retrieve through the Polywhaler plugin. It is fitted to price markets on Polymarket and Kalshi, the two prediction markets that the plugin covers. Together with the forecast, the plugin provides its source markets and its history. The related tools are `get_btc_forecast`, `list_btc_forecast_markets` and `list_btc_forecast_history`.